**I run marketing for a small shop and I've never written a database query in my life. I assume I'd have to learn SQL before Coupler.io is any use to me in Claude?**

No, at least according to Coupler.io's listing in the Claude marketplace. It says users can analyze data without SQL (the query language used with databases) or coding skills. The described workflow is to connect to hundreds of data flows and dashboards and then ask questions in natural language. The listing's own comparison is that you get answers "just by asking like you'd ask your colleague." So where an analyst might write a query, you would type an ordinary question about your connected data into Claude. The listing files this feature under the heading "Access data via natural language."